**Claude model selection: speed versus output quality**

Claude model selection, as described in the evaluation of the Claude Cookbook guide on retrieval augmented generation (published July 2, 2024, in the Claude 3 era), is a matter of balance. The model should be chosen so that speed or latency and output quality are weighed against each other for the specific use case. In that recorded run, the answer generated by the RAG system added Claude 3 Haiku as a specific example, and the judge accepted it as consistent with the reference answer.